A portfolio manager's assistant has filled three historical columns for earnings and cash flow from the latest annual filing, yet the balance sheet columns stop at two. She suspects she downloaded an incomplete document.

Nothing is missing from it. The SEC Filings Data Extraction Reference, part of the 3-statement-model skill in Anthropic's anthropics/financial-services repository, explains that a 10-K provides 3 years of income statement and cash flow data but only 2 years of balance sheet. The reference still requires a minimum of 3 years of history for all three statements, so the third year's balance sheet has to be pulled from the prior year's 10-K.

She therefore needs two annual filings: the latest one and the one before it. If the model also needs quarterly granularity, the reference says to use 10-Qs to fill it in.